An events planner, Oluwaseun, wants his automation to register a new file in Google Drive under a client's folder, then move it to a different folder once the booking is confirmed. He is unsure where the file's actual content fits in.

The google-drive-api skill's reference (google-drive plugin, anthropics/claude-tag-plugins) separates metadata from content. In the Google Drive API v3, `POST /files` creates a metadata-only file. Its body is a File resource with `name`, `mimeType`, `parents[]`, `description`, `properties{}` and `appProperties{}`:

```
POST /files
Content-Type: application/json

{"name": "Seating plan", "parents": ["FOLDER_ID"]}
```

`PATCH /files/{fileId}` updates metadata, with the fields to change in the body. It takes the params `addParents`, `removeParents` and `supportsAllDrives`, and the first two let Oluwaseun change which folder holds the file. Including content at creation, or updating it later, requires the `/upload` host instead.